Keep-alive on a TCP socket is a network-level mitigation for long Claude API requests. It can lessen the impact of idle connection timeouts, though only on some networks. The problem it targets is that certain networks might drop a connection that has been idle for a variable period, which can make the request fail or time out without a response from Anthropic. Users of the Anthropic SDK already have the TCP keep-alive socket option set for them. Anyone building a direct API integration can set it in their own client.